Total failure, not merely missing search results, is the risk that a self-hosted Claude Managed Agents operator takes by enabling web tools behind an unchecked gateway. For agents with the default toolset, each turn fails if the two web tool definitions are rejected on the way to the provider. The preventive step is a confirmation from the model gateway's owner that the `web_search` and `web_fetch` definitions arrive unchanged at a provider that runs them.